**Our release notes come from one Claude API call. I want a checkpoint where I can see what got criticized before the final text. How would you structure that?**

Use self-correction, the most common prompt chaining pattern with Claude. Prompt chaining means splitting one task into sequential API calls, and this version has three:

1. Generate a draft of the release notes.
2. Have Claude review that draft against your criteria.
3. Have Claude refine the draft based on the review.

Because every step is its own API call, your application holds the draft, the review, and the revision as separate outputs. You can log each one, evaluate it, or branch at any point. The review step is the checkpoint you described: read it or score it before sending the refinement call.